**Turning a folder of house rules into something the Claude API stores**

Marisol builds internal tools for a chain of veterinary clinics. She keeps a folder of instructions and templates for writing discharge notes, and her application pastes all of it into every request. She wants to upload the folder once and get back a record she can point to.

The Claude API's Create Skill endpoint fits this. A request to `POST /v1/skills` takes uploaded files, creates a new Skill from them and returns a Skill object. A Skill is built from files that share one top-level directory with a SKILL.md file at its root, so Marisol arranges her folder that way first. The returned object includes the Skill's unique `id` and a `latest_version_id` for its newest version, and she saves both in her configuration.